A backend developer has a key and a secret for her Zoom Meeting SDK bot and needs the SDK authenticated before the bot joins any meeting. The meeting-bots guide in the Zoom plugin (anthropics/knowledge-work-plugins) does this in two steps, first generating a JWT and then handing it to the SDK:

```cpp
void generateJWT(const string& key, const string& secret) {
    auto iat = chrono::system_clock::now();
    auto exp = iat + chrono::hours{24};

    m_jwt = jwt::create()
        .set_type("JWT")
        .set_issued_at(iat)
        .set_expires_at(exp)
        .set_payload_claim("appKey", claim(key))
        .set_payload_claim("tokenExp", claim(exp))
        .sign(algorithm::hs256{secret});
}

AuthContext ctx;
ctx.jwt_token = m_jwt;
m_authService->SDKAuth(ctx);
// Wait for onAuthenticationReturn callback
```

The token has type "JWT", is issued now and expires 24 hours later. Its `appKey` claim carries the key, its `tokenExp` claim carries the expiry, and the secret signs it with HS256. After calling `SDKAuth`, the bot waits for the `onAuthenticationReturn` callback.